An account manager named Tomoko handles customer onboarding at a web agency. A yoga studio has just signed up, and she has a checklist: set the studio up as a customer, hand over its site, send the owner a way to sign in, and give the account some credits. She would prefer to do all of it in the Claude chat she already has open.

For an agency on Lindo AI, a website builder platform for agencies, the Lindo AI extension for Claude goes beyond creating sites. Its listing in the Claude marketplace says users can also manage clients, assign websites, generate magic login links and allocate credits, "all without leaving the conversation." Those four abilities line up with Tomoko's checklist. The tools named for them are `create_client`, `list_clients`, `assign_website`, `generate_magic_link` and `allocate_credits`.